**Sent a user profile ID with my token and still got 404**

*Claude Platform. The flagged message was sent with a user profile, so I added `anthropic-user-profile-id` to my access-token request. No luck. What's missing?*

The credential is the blocker. In the beta Safety Cases API, an access token can't read a message that was sent with a user profile, and the request returns a 404 error. Some Enterprise Admin API keys can read these messages, and only in some organizations.

With a key that can, put the ID of the user profile belonging to that message in the `anthropic-user-profile-id` header. Omitting the ID returns a 404 error, and so does sending a different user profile's ID. Without such a key, check the workspace's Case bucket, if it has one, for the message's Transcript file.